Farida built a small settings page for her nonprofit's IT volunteers. When someone empties the name box for a connected bucket and clicks save, her code sends `""`, and she expected that to remove the label.

An empty string is not a valid value here. Her page calls the Claude API's beta Update External Storage endpoint, whose `display_name` parameter has a minimum length of 1 when it is a string. The way to clear the name of External Storage, a bucket in the organization's own cloud account, is to send null:

```bash
curl https://api.anthropic.com/v1/organizations/external_storage/$EXTERNAL_STORAGE_ID \
    -H 'Content-Type: application/json' \
    -H 'anthropic-version: 2026-10-21' \
    -H 'anthropic-beta: efs-2026-10-01' \
    -H "Authorization: Bearer $ANTHROPIC_API_KEY" \
    -d '{"display_name": null}'
```

Farida changes her handler so that an empty box becomes JSON `null`. Clearing works whatever status the storage has.